To let Claude query Datadog from Claude Tag channels, an admin first identifies which Datadog site the account is on, since there is a separate entry per site, such as Datadog (EU) or Datadog (US5). The admin then picks that entry after clicking Add, enters Claude's API key and Claude's application key, and saves with Connect. A service's first credential goes live in all workspaces and channels on saving. All of this happens under Organization settings > Claude Tag > Claude's connectors.